**Reference: documenting an analysis so that others can reproduce it**

According to the `/validate-data` skill in Anthropic's Data Analyst plugin, every non-trivial analysis should carry documentation in a markdown template with eight sections:

- **Question:** the specific question being answered.
- **Data Sources:** each table with an "as of" date, and each file with a note on where it came from.
- **Definitions:** exactly how each metric is calculated, exactly how segment membership is determined, and the time period's start date, end date and timezone.
- **Methodology:** the steps of the approach, numbered.
- **Assumptions and Limitations:** each assumption with why it is reasonable, and each limitation with its potential impact on conclusions.
- **Key Findings:** each finding with supporting evidence.
- **SQL Queries:** all queries used, with comments.
- **Caveats:** what the reader should know before acting.

SQL or Python code that may be reused gets its own header. The skill's sample is a docstring, a descriptive text block at the top of the code, written for a monthly cohort retention analysis:

```python
"""
Analysis: Monthly Cohort Retention
Author: [Name]
Date: [Date]
Data Source: events table, users table
Last Validated: [Date] -- results matched dashboard within 2%

Purpose:
    Calculate monthly user retention cohorts based on first activity date.

Assumptions:
    - "Active" means at least one event in the month
    - Excludes test/internal accounts (user_type != 'internal')
    - Uses UTC dates throughout

Output:
    Cohort retention matrix with cohort_month rows and months_since_signup columns.
    Values are retention rates (0-100%).
"""
```

The header records the analysis name, author, date, data source, last-validated date and result, purpose, assumptions and output.